**Q: My company pays for Claude Team, so as a regular member I should be able to reach a human support agent, right? The bot isn't giving me that option.**

Not directly. On a Claude Team plan, members who aren't owners chat with Fin, Anthropic's AI support agent, and human specialist support is not directly available for that seat type. The same applies to non-Admin members of a Console organization.

There is still a path to the human team. If Fin can't find a resolution and the issue needs escalation to a specialist, your account's Primary Owner, Owner or Console Admin can reach out on your behalf. Give that person your work email address, any error messages or screenshots, and the time the issue started.